**Someone else owns the S3 name I typed into Connect storage. Same fix for Terraform and CloudFormation?**

Mostly. In both cases, for Enterprise Frontier Safeguards (EFS, in beta) customer-owned storage, you delete the storage destination in the Claude Console and connect a new one with a different bucket name. The details differ by tool:

* **CloudFormation:** Delete the failed stack too.
* **Terraform:** When another AWS account holds the name, Terraform creates nothing, and applying again won't help. After connecting the new storage destination, apply with the commands that the dialog gives you for it.

This doesn't cover a bucket that your own AWS account already has from an earlier Terraform apply. There you keep the name and restore the folder's state or run `terraform import`.